A developer looking for the place to confirm a Claude workspace's at-rest storage location will find it on the form for a new workspace. In the Claude Console, the Workspaces page (`platform.claude.com/settings/workspaces`) has a **Create workspace** button that leads to `platform.claude.com/settings/workspaces/new`. That form asks for a name and shows the **Workspace geo** field to confirm, and clicking **Create workspace** finishes the process. The choice is permanent, with `"us"` as the single current option. Claude Platform on AWS and Claude Models on Google Cloud (Anthropic managed) don't allow configuring it.